# Setting up Claude Cowork to keep a decision log

"Thread to decision doc" is a Claude Academy use case for Claude Cowork. It turns a long chat thread or email chain into a decision log entry that states what was decided, who owns each next step, and what remains open. Claude Academy lists it at about 10 minutes. These steps prepare the workspace.

1. **Connect your tools.** Add one connector for every tool that you want Claude to use. Claude is more powerful when it works directly with your systems, and permissions and access stay under your control.

2. **Set a working folder.** Keep a folder named `Decisions/` and give Claude access to it in the Claude desktop app. The folder holds the running decision log, a file such as `decision-log.md`, and Claude adds each new entry to it.

3. **Add material that connectors can't supply.** Where a connector isn't an option, put exported email chains or pasted threads into the same folder. A working folder might then look like this:

```
Team / Decisions
  decision-log.md
  pricing-thread-export.txt
  vendor-email-chain.pdf
```

4. **Create a project if logging is routine.** A team that records decisions regularly should make a project from the `Decisions/` folder, so that the log format stays attached.

With these pieces in place, Claude has the conversation to read, through a connector or as a file, and a log to write to.